While fixing a build script, release engineer Hana notices an uneven pattern in Claude Code: some shell commands and some web pages go through instantly, while others wait for her answer. Her session is in Manual mode, which explains the split.

Manual mode asks before Bash commands, apart from a built-in set of read-only commands. It asks before WebFetch retrieves a page, unless the page is on one of a built-in set of preapproved documentation domains. WebSearch requires approval as well.

These defaults belong to Manual mode only. Claude Code's other permission modes change which of these actions prompt her. If Hana would prefer not to answer routine prompts herself, auto mode has a classifier review actions in her place.